**Termination signals by delivery mode**

The termination signal of the Model Context Protocol Events extension (SEP-3415, created 2026-10-05) tells a client that the server has ended its subscription, and it travels differently in each delivery mode. In push mode, the server sends `notifications/events/terminated` on the stream. In poll mode, the next `events/poll` request gets a JSON-RPC error response. In webhook mode, the server POSTs a signed `{"type":"terminated",...}` envelope to the callback URL, for example:

```json
{"type":"terminated","error":{"code":-32024,"message":"Forbidden","data":{"reason":"Access revoked"}}}
```